**Connect** and **Needs vault** appear on a tunneled MCP server's card in the Claude Console's Create session dialog box for Claude Managed Agents. They matter because an MCP tunnel (research preview on Claude Platform) carries traffic to the upstream server without authenticating to it. For a server that requires OAuth or a bearer token, click Connect and save a credential in a vault. When the card shows Needs vault instead, add a vault under **Credential vaults** holding a credential for the card's **Resolves to** URL. Ignore both if the server requires no authentication.